**Calling the REST API directly: which endpoint reports how a graded run is going?**

No SDK on our stack. We define outcomes on Claude Managed Agents sessions and check on them from a scheduled job.

**Answer:** Poll `GET /v1/sessions/{session_id}` and read `outcome_evaluations[].result` from the response. Managed Agents is in beta and requires the `managed-agents-2026-04-01` beta header.

Until an evaluation completes, meaning the grader's check of the work against your rubric, that field reports `pending`, `running` or `evaluating`. None of those three is a verdict, so have the job check again later. A completed evaluation shows a value such as `satisfied`.

The other route is to listen on the session's event stream for `span.outcome_evaluation_end`, which carries its own `result` field.